**When the self-test's control request fails**

In the `drop_block_probe.py` self-test, the honest replay returns a thinking block with its history unedited and should lose nothing. A reported drop on that request means a component between the Python probe and the Claude API is already changing the conversation; a proxy, an SDK middleware and a serializer are typical candidates. On models with preserved thinking, such as Claude Haiku 5.5, this is a reason to stop measuring and to record the result as the first finding.